Getting a Claude agent's answer back into the right Slack thread does not require the server to keep state if the routing information travels with the session. An `app_mention` from Slack starts a Managed Agents session whose metadata says where to reply, the `session.status_idled` webhook signals that the work is finished, and a `chat.postMessage` call delivers the reply in-thread. This stateless design is the Slack × Claude Managed Agents bridge, found under `managed-agents/slack` in anthropics/claude-quickstarts on GitHub.